Your test request succeeds, Claude says hello, and the Claude Console's Authentication events tab lists nothing for it. Workload Identity Federation, the process that swaps an Idira Secure Workload Access JWT-SVID (a short-lived identity token) for an Anthropic access token, was not what authenticated that request; the SDK used a different credential. The remedy is to remove `ANTHROPIC_API_KEY` and `ANTHROPIC_AUTH_TOKEN` from the workload's environment and try once more.